**Why advisor-side cache misses appear in long conversations**

Cache misses on calls to Claude's beta advisor tool, where an executor model consults a stronger model, can come from the context editing option `clear_thinking` when `keep` is not `"all"`. The penalty is cost alone; the advice is just as good. With thinking on and no explicit configuration, Opus models before Claude Opus 4.5, Sonnet models before Claude Sonnet 4.6 and Haiku models through Claude Haiku 4.5 default to `keep: {type: "thinking_turns", value: 1}`, which triggers the misses. The fix is `keep: "all"`. Separately, advisor tool blocks and `clear_tool_uses` lack full compatibility.